**Secondary release manager in MCP: the step before primary**

The secondary release manager of the Model Context Protocol (MCP) project moves up to primary release manager for the following release. That promotion leaves the secondary post open, and the Core Maintainers, MCP's project-wide technical leadership, select a new secondary before planning for that following release begins. One exception applies: the primary release managers for the first release do not need earlier service as secondary release managers.